The build-mcpb skill in the mcp-server-dev plugin puts security on the developer of an MCPB, a local MCP server bundled with its runtime. It states that every path must be validated and every process spawn must be allowlisted, "because nothing stops you at the platform level." Filesystem and network scoping do not exist in the MCPB manifest, so the skill tells developers to build those limits themselves in their tool handlers.